**For learning purposes, what's the bare-bones Python for reacting when Claude wants a tool?**

Check `stop_reason` on the Claude Messages API response, then run each `tool_use` block through your own function:

```python
def execute_tool(name, tool_input):
    return f"Weather in {tool_input.get('location', 'unknown')}: 72°F"

if response.stop_reason == "tool_use":
    for block in response.content:
        if block.type == "tool_use":
            result = execute_tool(block.name, block.input)
```

Afterward, return each result to Claude in a `tool_result` block so it can write its final response. If the request enables Resumable Messages (beta), the tool calls can be in earlier responses of the turn, and that feature's steps apply instead. For most implementations the tool runner is the better choice, because it automatically handles tool execution, result formatting, and conversation management.